Reconciling a Claude bill is a job for the invoice, since the beta Usage and Cost Analytics API can still revise a month after it closes. Recent numbers move for another reason: data generally arrives inside 4 hours and sometimes needs up to 24. A report that should come out steady between runs must end where the data is already complete. Set `ending_at` no later than a marker that a previous response gave you, the field named `data_refreshed_at`.